Priya, a paralegal, reads automated summaries of subleases every morning. When a summary says nothing about a deposit, she cannot tell whether the agreement has no stated deposit or the summary simply skipped it, so she rereads the contract by hand.

One sentence in the prompt sent through the Claude API addresses this. The Claude Cookbook's guided sublease prompt lists the fields to cover, including the security deposit, and then tells Claude how to mark a gap:

```text
If any information is not explicitly stated in the document, note it as "Not specified".
```

In the Cookbook's example, `claude-sonnet-5-5` summarized a sublease between Cohen Brothers, LLC and Taberna Capital Management, LLC, and the term and rent portion included this line:

```text
- Security Deposit: Not specified
```

Priya can ask the developer of her tool to add that instruction, so that a listed field with no stated value shows up with an explicit label.